**I figured Claude Code just suggests commands for me to paste. Can it really run my package manager or my own scripts?**

It can run them. When you start Claude Code by running `claude` in a directory, it gains access to your terminal, and that means any command you could run yourself. Build tools, git, package managers, system utilities and scripts are all included.

The rule of thumb is that if you can do something from the command line, Claude can do it too. You can therefore ask Claude Code to run the build or execute one of your scripts, without copying commands back and forth.